**Q: I assumed the legal-clinic plugin checks case citations out of the box. Doesn't it?**

Not until a research tool is connected. The cold-start-interview skill in Anthropic's claude-for-legal legal-clinic plugin instructs Claude to advise the professor to connect one before the first case review or memo. According to that advice, every citation is flagged as unverified when no research tool is present, and once one is connected, citations are verified against a current database. How you connect depends on where you're working. In Cowork, go to Settings → Connectors. In Claude Code, authorize the tool when a skill prompts you.